**Once every project has a `cost_code`, all our Claude Enterprise spend is attributed. Correct?**

Not quite, and it's worth telling finance up front. A project tag, a label such as `cost_code` set to `CC-4410` on a claude.ai project, counts only for usage that happens inside that project. Some usage belongs to no project at all, so no project's tags can cover it. A second limit is that project tags count in some Claude products only. The Claude Help Center article "Track spend by cost code with project tags" covers which: `https://support.claude.com/en/articles/18251257-track-spend-by-cost-code-with-project-tags`. Both limits are worth planning for before you build on the project tags Admin API, which is in beta.